The Workload Identity Federation audience used by the MCP tunnel Helm chart (Claude Platform, research preview) defaults to `api.anthropic.com`, without a scheme. The federation-rule form in the Claude Console suggests `https://api.anthropic.com` instead. Authentication fails unless the chart's value and the rule's value match byte-for-byte. Either enter `api.anthropic.com` as the rule's audience, or change the chart through `api.wif.audience` in `values.yaml`:

```yaml
api:
  wif:
    audience: "https://api.anthropic.com"
```